athletedata, a fitness coaching plugin in the Claude marketplace, includes two analysis tools, three coaching note tools and four food log tools among the tools shown on its listing:

```
analyze_dose_response
analyze_pattern

coaching_note_create
coaching_note_get
coaching_note_delete

food_log_entry
food_log_get
food_log_update
food_log_delete
```

The food log group has an update tool, and the plugin's listing names logging meals as one of the things Claude can do.